**How do I pull a federation rule out of a single workspace without archiving it? And does the list of its workspaces come in pages?**

Use the rule's workspaces subresource in the Claude Admin API, which controls where a Workload Identity Federation (WIF) rule can mint tokens. Send `DELETE` to `/v1/organizations/federation_rules/{rule_id}/workspaces/{workspace_id}` to remove that one workspace. The parent path, `/v1/organizations/federation_rules/{rule_id}/workspaces`, takes `GET` to list the rule's workspaces and `POST` to add one.

That list is not paginated. It returns the full set in one response, unlike the service-account, issuer and rule lists, which hand back a `next_page` cursor. All of these calls authenticate with an `org:admin` OAuth token.